**Questions and answers on three skills in the Descope plugin for Claude**

*Does the Descope plugin in the Claude marketplace help with passwordless sign-in?*

Yes. Its `descope-auth` skill, which integrates Descope authentication into applications, names three passwordless methods: OTP (one-time passwords), Magic Link and Passkeys. The skill is equally meant for implementing login, signup, OAuth, SSO (single sign-on) and MFA (multi-factor authentication).

*Is the guidance from `descope-auth` the same for every application?*

According to its description, the skill detects the framework in use and then provides targeted guidance.

*A project currently runs on Auth0. Which skill handles questions about switching?*

That is the job of `auth0-to-descope`, which is to be used whenever anyone asks about migrating from Auth0 to Descope.

*Must the person asking be the one who performs the Auth0 migration?*

No. The skill names two audiences: developers doing the migration themselves and technical leads evaluating the move.

*Where does work on permissions and relations go?*

It goes to `descope-fga-schema`. FGA stands for fine-grained authorization, and this skill can author, edit or apply a Descope FGA schema. It works in the ReBAC/ABAC DSL, where ReBAC is relationship-based access control, ABAC is attribute-based access control and DSL means domain-specific language.

*Can `descope-fga-schema` change a schema that already exists?*

Modifying an existing schema is one of its stated uses, along with creating a new one and adding types, relations, permissions or conditions.